Two files have to outlast each cycle for a scheduled Claude Agent SDK review to pick up where the last one ended: the SDK's transcript of the session and the `.last_review_session` file that the Python script keeps beside itself. For this reason the Claude Cookbook's repository reviewer, `scheduled_review.py`, needs a host whose local files persist between runs. The account matters as well. Choose a user that can reach only the files the review requires, run the job under it, and stay logged in as that same user for all of the setup steps.